**My Claude Code project is one long conversation, so Claude still has everything I said weeks ago, right?**

Don't count on it. The project conversation works from recent messages, recent threads, and project memory rather than its full history. Anything Claude should remember belongs in project memory, so put it there instead of relying on an old message.

Threads, the sessions that do the individual tasks, compact automatically, so Claude manages their context for you. A single thread can still outgrow its context, and when that happens it shows "Claude ran out of context on this turn". This describes Projects, which are in public beta on Pro, Max, Ultra, Team, and Enterprise plans.